A ticketing startup's architecture diagram has one box labeled "agent service, run by the cloud vendor." Two teams share the diagram: one reaches Claude through Claude Platform on AWS, and the other through Claude Models on Google Cloud (Anthropic managed).

The label is wrong for both teams. When Claude Managed Agents is used through either of those platforms, Anthropic operates the service. The cloud vendor is the operator on Amazon Bedrock, where AWS runs the service and the agent's built-in tools execute in your AWS account or on your machine. Managed Agents is in beta on all three. The two Anthropic-operated platforms still differ from the Claude API. A self-hosted sandbox's worker (the program that you run to execute tool calls) uses the platform's credentials, only cloud environment sessions can use memory stores, and MCP tunnels are unavailable. Each platform's guide describes what differs there.